**I always took `program_error` to mean the agent wrote a bad workflow. Is that its only meaning in Claude Managed Agents?**

No, two routes lead to it. A workflow is the program an agent writes to run many agents (dynamic workflows, beta).

In the first route, the server discovers after the start that the workflow breaks a rule for workflows, other than a limit. A `workflow_run.error` arrives first, and the run can then end with `program_error`.

In the second, a thread's model request is rate limited or the model is overloaded, the retry status reaches `exhausted`, and the thread fails. If the workflow lets that failure end the run, the ending is `program_error` too. Here the error doesn't name the cause, so read the failed threads' events to find it.